# How to install Claude for Android

Claude for Android is Anthropic's Claude app for Android devices. You get it from the Play Store, and there are two ways to reach its listing.

**Before you start**

Check which version of Android your device runs. The app supports Android 8.0 Oreo and above, so a device on an earlier version is not supported.

**Route 1: search the Play Store**

1. Open the Play Store on your Android device.
2. Search for "Claude by Anthropic."
3. Open the app listing.
4. Click "Install" to start the download.

**Route 2: go straight to the listing**

1. Open this address: https://play.google.com/store/apps/details?id=com.anthropic.claude
2. Click "Install" on the listing to start the download.

Both routes lead to the same Play Store listing and end with the same "Install" button. Searching suits someone who already has the Play Store open. The direct address suits someone who wants to skip the search, or who is sending the listing to a friend or colleague. When you pass the address along, mention the Android 8.0 Oreo minimum as well, so that the other person can confirm that their version is supported before trying to install.